Claude for Small Business is a plugin, and Claude Cowork is where it runs. Getting started takes four steps. First, the owner installs the plugin. Next comes this command:

```
/smb-onboard
```

After that, the owner connects the tools that the business uses and then picks a task for Claude to work on.